Where the PDF lives decides how a Java program describes it to the Claude API. A report that is reachable at a web address calls for `UrlPdfSource`, and one that the program has already encoded as base64 calls for `Base64PdfSource`. A title for the document is optional. Both source objects go into the `.source(...)` call of the Claude Java SDK's document block builder, `DocumentBlockParam.builder()`.

```java
DocumentBlockParam fromUrl = DocumentBlockParam.builder()
    .source(UrlPdfSource.builder().url("https://...").build())
    .build();

DocumentBlockParam fromData = DocumentBlockParam.builder()
    .source(Base64PdfSource.builder().data(base64String).build())
    .title("My Document")
    .build();
```